AI Teammates are agents built by Asana. They work alongside people in Asana projects, take on tasks and draft deliverables. According to Anthropic's post of September 28, 2026, the Asana team used Claude Managed Agents, Anthropic's suite of APIs for building and deploying agents, and added advanced features faster than it could have otherwise.